**Data enrichment providers in Anthropic's sales plugin: what's included, and what's just an alternative?**

Five servers are included for data enrichment in the sales plugin, which is part of Anthropic's knowledge-work-plugins GitHub repository: Clay, ZoomInfo, Apollo, Lusha and Crunchbase. One further product, Clearbit, is listed as another option rather than as an included server. Across the repository's plugins, the category goes by the placeholder `~~data enrichment`, a token that stands for this kind of tool without naming a vendor. The sales skills depend on the category, not on one provider, so any connector in the data enrichment category works.